**Finding cash, payroll and receivables figures in QuickBooks**

For a cash position, Claude looks to the QuickBooks balance sheet. Payroll expense is read from the payroll lines of the Profit and Loss report, and the same report, split by class or location, gives revenue by location or class. Product-level sales are in the sales by product summary. Aging of accounts receivable is drawn from the AR aging summary, never without constraints on the call. These pairings are laid out in the QuickBooks mapping of the report-builder skill, which ships in Anthropic's small-business plugin.